Lena, a release manager, has an allow rule in Claude Code for a tool from one of her company's claude.ai connectors. Claude Code still asks her on every call, and switching to `auto` mode changed nothing. Her unattended nightly `-p` run fails on the same tool.

The explanation is an organization setting. If an organization has set a claude.ai connector tool to `ask`, and that setting reaches Claude Code in the session, allow rules for that tool don't take effect. Claude Code prompts each time Claude calls the tool, even in the `auto` and `bypassPermissions` permission modes.

Where no prompt can be answered, the result is a refusal. In `dontAsk` mode, or in a `-p` run with nothing to answer the prompt, Claude Code denies the call instead. Lena can approve each call at the prompt in an interactive session, but another allow rule won't remove it.